**Listing paused agents with `GET /v1/agents?include_archived=true`**

```
GET /v1/agents?include_archived=true
```

This request, sent to your self-hosted Claude Managed Agents server as an administrator, gives you the list of agents to pause again after a database restore. Read every page of the results before the restore, and note each agent whose `status.type` is `pausing` or `paused`. On Kubernetes, read the list once more just before you stop the servers. If no server is running, first start only the new release's servers and then read the list from them.